`POST /v1/messages/batches` on the Claude API creates a Message Batch, a group of Messages requests processed together. With curl, the call goes to `api.anthropic.com`, passes the API key as a bearer token and sets `anthropic-version: 2026-10-21`. This example submits one request to `claude-opus-5-5`:

```bash
curl https://api.anthropic.com/v1/messages/batches \
    -H 'Content-Type: application/json' \
    -H 'anthropic-version: 2026-10-21' \
    -H "Authorization: Bearer $ANTHROPIC_API_KEY" \
    -d '{
          "requests": [
            {
              "custom_id": "my-custom-id-1",
              "params": {
                "max_tokens": 1024,
                "messages": [
                  {"content": "Hello, world", "role": "user"}
                ],
                "model": "claude-opus-5-5"
              }
            }
          ]
        }'
```